**The 90-second wait and Send now**

Up to 90 seconds was how long a message or Retry waited when a Claude Desktop Code SSH session on Mac or Linux reconnected through a slow jump host or proxy command, except where `ConnectTimeout` was set in the SSH config. Version 4.23118.0 of 2026-11-05 introduced that wait. The same release kept any message stuck for over a day above the message box, where only pressing Send now released it to the host.